**Q: I remember hearing that MCP servers could hand Claude skills, but I thought that was still a beta thing. Is it?**

It was in beta, but it no longer is. The Claude changelog entry titled "Skills from MCP servers are now generally available" announced the change, stating that "Skills over MCP is out of beta." The feature covers skills, meaning instructions for doing a task well, that an MCP server delivers to Claude alongside its tools. General availability did not mean the same default for every customer, though. Pro, Max, and Ultra plans had the feature on by default, while Team and Enterprise plans had it off by default, with the organization able to turn it on.